Two sales reps ask Claude for a presentation in nearly the same words. One receives a file to download, while the other gets something she can keep revising with Claude. They wonder which account is broken.

Both outcomes are expected. When Claude creates a document with a Skill (a folder of instructions, scripts, and resources that it loads for a specialized task), the output is a downloadable file. That file can be saved to the computer or directly to Google Drive.

The exception applies when Claude Slides and Claude Docs are turned on for a user. In that case, asking for a deck or a document can create an artifact instead, which the user keeps working on with Claude and then exports when done. A rep who gets the artifact finishes her revisions with Claude and exports at the end.